To refine hotel results accurately across follow-up requests, the identifiers from earlier requests should be used again. The reason is that the tools involved work on specific Tripadvisor location IDs or hotel IDs. This advice on re-using identifiers comes from the Claude marketplace listing for the Tripadvisor plugin, a server for querying Tripadvisor's hotels data.